**Q: Quick way to see what Claude Tag is hooked up to in a channel?**

Ask Claude directly in that Slack channel:

```text
@Claude what can you access from this channel?
```

Use this to check the channel's connections, such as the GitHub connection that repository work depends on. The reply also lists which repositories the channel can reach, so one message tells you whether the repository you care about is available before you send a real request. If a connection you need is missing, an admin can add it. Run the check in the channel where you plan to work, because admins grant repositories to specific channels.